A facilities manager's to-do bot shows buttons to open, finish or remove a job, and all the clicks reach the same place on the server. Her developer has to tell them apart and find which job was meant.

In Zoom's `task-manager-sample`, described in the Zoom plugin's Team Chat samples reference, read, update and delete are all handled in the `interactive_message_actions` event. The prefix of `actionItem.value` picks the operation: `view_task` calls `db.getTask`, `complete_task` calls `db.updateTaskStatus(taskId, 'completed')`, and `delete_task` calls `db.deleteTask`. The update case looks like this:

```javascript
case 'interactive_message_actions': {
  if (actionItem.value.startsWith('complete_task')) {
    const taskId = actionItem.value.split('_')[2];
    await db.updateTaskStatus(taskId, 'completed');
    await sendStatusUpdate(toJid, accountId, taskId);
  }
}
```

All three cases extract the task ID with `actionItem.value.split('_')[2]`. Each prefix has two underscore-separated words, so index 2 is the piece after them.